Verify queries in escalated rounds of `/math-proof:siege` (math-proof plugin) are tightly limited. Only the audit rule's goal audits are allowed, including those certifying a goal that was proved and then raised, plus one chain check of a PROVED step. The final two rounds are the exception: there up to two queries may verify, or write up in full, the standing results that the final document will present. The judge recognises those rounds because the brief's opening 'Step: plan round …' line carries the words "one further round" or "the final round".